The Padlet connector for Claude has a group of functions for admins of school and team libraries on Padlet, the visual board platform. These admins can manage membership and invitations, per-role permissions, approved email domains, content safety, and allowed attachment types. They can also manage single sign-on (SSO) configuration, which covers OAuth providers and SAML.